**Migrating from the Messages API to Managed Agents: does refusal retry come along?**

*Our SDK client has the fallback middleware today. We're moving part of the workload to Managed Agents and I'd like to carry the behavior over.*

It stays behind. Client-side fallback, the middleware that resends a refused request to the next model in your list, is not available for Managed Agents. The Messages API is the only API it supports, where it is in beta on select models and handles calls to the SDK's beta Messages methods, such as `client.beta.messages.create` in Python. The part of your workload that remains on the Messages API keeps its retries. For the Managed Agents part, plan to handle the refused turn without this middleware.